**Q: A long response stopped partway because it hit a limit. Do I have to start over, or can it pick up where it left off? I work through Anthropic's `ant` CLI.**

It can be continued. Version 2.24.0 of the `ant` CLI, released on 2026-12-22, added API support for resumption. Resumption takes two steps: send the `resumption-2026-10-08` beta, and enable `resumption`. With both in place, you can continue a response that stopped at a limit. The same release added support for server timeouts through `server_timeout_minutes`, which sets how long the server works on a request. Resumption is gated behind that beta value, so enabling `resumption` goes together with sending `resumption-2026-10-08`.